At 2 a.m. an on-call engineer unblocks a stuck agent by changing its network rules by hand at the gateway. Next morning his manager asks whether the change was checked and logged.

In the openshell-policy reference (anthropics/claude-quickstarts), both NVIDIA OpenShell commands for this take effect at once, with no proof against the ceiling, the signed limit on a kind of agent's network access:

```
openshell rule approve
openshell policy update
```

The record depends on which one he ran. `grow`, the step that decides proposals, records an approved proposal as a grant marked `approved_by: gateway`. A `policy update` has no proposal, so nothing records it.

The check comes later. `verify-sandbox` examines the whole policy, however it got there, at the session's next work item. Until that work item arrives, the edited policy runs unproved.